The IT team at a regional hospital supplier has thirty Slack channels where Claude helps with order questions, and one engineer wants to script their configuration instead of clicking through claude.ai. Before she writes anything, she needs to know whether her company can call an API for this at all.

The Claude Tag API is what such scripts call, directly or through a Terraform configuration. Two conditions apply. It is available only to Claude Enterprise organizations, so she should first confirm that her company has Claude Enterprise. It is also in beta, and its beta header is:

```
experimental-claude-tag-2026-10-21
```

If the organization is not on Claude Enterprise, the Claude Tag API is not open to it.